Rosa works through a backlog of GraphQL tickets with an AI coding agent, and she keeps pasting documentation pages into the chat by hand so that the agent has the official text in front of it. She wants the agent to reach that material itself.

Apollo GraphOS Tools addresses this. It appears in the Claude marketplace as the plugin named "GraphOS MCP Tools," with the tagline "Search Apollo docs, specs, and best practices." It is a hosted MCP server, and it gives AI coding agents direct access to two bodies of material: Apollo's official documentation and the Apollo Connectors specification. With that access, Rosa's agent can consult both directly instead of waiting for her to copy them in. The marketplace listing has an "Add to Claude" link for adding the plugin.